A React design system that lives in a repository can be published to claude.ai, where it becomes a Design System artifact. Claude Code does this through the `/design-sync` skill, and text after the command names the system, as in `/design-sync Acme DS`. The sync stops unless you run v2.1.329 or later in a session that meets the publishing requirements. Sessions on a third-party provider, or ones that go through a Claude apps gateway, cannot use the command at all.